A website that serves a page to Claude is a third party with retention policies of its own. Its publisher might hold on to data about the request, with fetched URLs and request metadata as examples. This remains possible when the page is retrieved through the web fetch tool (`web_fetch`) on Claude Platform, even though that tool is eligible for zero data retention (restrictions apply to Covered Models). The eligibility does not bind publishers.